# Deployment Memo: Claude's Web Fetch Tool on Microsoft Foundry

**To:** teams shipping Claude features through Microsoft Foundry

**Subject:** confirm who hosts your deployment before choosing a web fetch version

The web fetch tool, which retrieves webpages and PDFs for Claude, is stable on Microsoft Foundry, as it is on the Claude API, Claude Platform on AWS and Claude Models on Google Cloud (Anthropic managed). On Foundry, the versions you can use depend on whether Azure or Anthropic hosts the deployment.

| Version | What it offers | Hosted on Azure | Hosted on Anthropic |
|---|---|---|---|
| `web_fetch_20250910` | Basic fetch | Yes | Yes |
| `web_fetch_20260209` | Dynamic filtering only | No | Yes |
| `web_fetch_20260309` | Dynamic filtering and cache bypass | No | Yes |
| `web_fetch_20260318` (latest) | Dynamic filtering, and adds response inclusion control for agentic workflows | No | Yes |

Dynamic filtering means that Claude writes and runs code to trim fetched content before it enters the context window. It requires a Claude 4.6 or later model, or Claude Mythos Preview. An Azure-hosted deployment has no dynamic filtering, no response inclusion and no cache bypass, so a tool definition copied from a Claude API project that names a newer version has to be changed to `web_fetch_20250910`.

**For teams using Fable or Mythos models.** Web fetch supports `claude-fable-5-2`, `claude-fable-5-1` and `claude-fable-5`, along with `claude-mythos-5-2`, `claude-mythos-5-1`, `claude-mythos-5` and `claude-mythos-preview`. For Claude Mythos Preview, web fetch has a shorter platform list, namely the Claude API and Microsoft Foundry.